**The server URL I gave `claude mcp add --web` turns out to be on my claude.ai account already. The page that opened has no Connect button, and my terminal is still waiting. What do I do?**

Press Enter in the terminal. Claude Code then checks whether that MCP server works without a sign-in.

More generally, when a connector with the same address already exists on your account, what's left is to finish connecting it. You can sign in on the page the command opened, or you can connect it at claude.ai/customize/connectors. Pressing Enter is for your situation: no Connect on the page while the command is still waiting.

`claude mcp add --web` requires a claude.ai login and Claude Code v2.1.330 or later on Pro, Max, or Ultra, or v2.1.332 or later on Team or Enterprise.